Accuracy on Claude Opus 5 came back, in Anthropic's support-desk evaluation, with each of three removals. One took out rules that contradicted each other, another dropped a thinking setting that had been retired, and a third deleted a homemade scratchpad at odds with the model's own thinking. All three are stale text that no longer fits the model, the kind of leftover that costs accuracy rather than money.